**How to prepare the translation kickoff prompt in the Claude Code Migration Kit**

The Claude Code Migration Kit (GitHub repository anthropics/code-migration-kit-with-claude-code) collects prompts, templates and scripts for large-scale language migrations with Claude Code. Its prompt `prompts/04-translation-kickoff.md` starts Step 3, the translation step, and is used only after the stress test has been signed off.

*First, confirm the four prerequisites.*

1. RULEBOOK.md has been amended.
2. The inventory is complete.
3. A manifest exists at `migration/manifest.tsv`, pairing each source path with a target path according to the rulebook's naming rules.
4. `templates/settings.json` has been copied to the target repo's `.claude/settings.json`, so that the banned commands are actually denied.

*Next, fill in the placeholders.*

- `[100]` is the batch size.
- `[TODO(port)]` stands for your greppable markers, the TODO/PERF/BUG markers set out in rulebook §3.
- `[implementer model]` and `[reviewer model]` both come from the Model plan that was signed off at the feasibility gate.

The prompt speaks of a "file" as the unit of work. If your queue emits something else, such as modules or units, swap that word in.

*Finally, check the length.* The kit keeps this prompt short on purpose, on the grounds that by Step 3 "the rulebook is the prompt". Its test is blunt: "if your kickoff needs to be longer than this, your rulebook isn't done." An urge to pad the kickoff with translation guidance is therefore a sign that the rulebook still needs work.